**Q: We don't have a precise map of every country we touch. Am I right that a rough answer is enough for the product-legal interview's geography questions?**

You are right: the heading in the `cold-start-interview` skill reads "Jurisdiction footprint (even rough is fine)." These questions come in Part 1 of the setup interview for the product-legal plugin in Anthropic's anthropics/claude-for-legal repository. They cover three things. The first is where the users are: US-only, US + EU, or global. The second is where the employees and data centers are. The third is which markets drive a disproportionate amount of risk calibration, such as heavy EU exposure, a specific state regime you watch, or a country with a local regulator you're in dialogue with.